**Q: What do I need lined up before trying Claude in Microsoft Foundry? Want to file the requests with our Azure admin in one go.**

Ask for three things:

1. An Azure subscription that is active.
2. Access to the Foundry portal at https://ai.azure.com/.
3. An Azure role-based access control (RBAC) role for the Foundry resource, such as **Foundry User** or **Cognitive Services User**.

The Foundry resource in item 3 is the one created during provisioning. It holds your security and billing configuration, and your Claude deployments are created inside it. Those two role names are examples of suitable roles, so either one works as a concrete request to your admin. The Azure CLI is optional and doesn't need to be on the required list.